Vague feedback like "This doesn't look right" leaves Claude little to work with in Claude Design, so an exact instruction such as "Tighten the spacing between form fields to 8px" works better. When your brand's system already has the piece you want, call it by name, for example "Use the Primary Button component" or "Apply the Card layout pattern." The design system you import should be complete, with components, fonts, and styles. State the target devices up front, whether mobile, tablet, desktop, or only one. Save interactions, edge cases, and polish until layout and content are in place.